**Q: Our agent drives a browser through computer use and consults an advisor model. What in the tool setup breaks when we go from Claude Fable 5.1 to Claude Fable 5.2?**

Both features have a breaking change.

**Computer use:** declaring the earlier `computer_20251124` tool on Claude Fable 5.2 returns a 400 `invalid_request_error` on every platform except Amazon Bedrock, where the earlier tool is still accepted. Move to the `computer_toolset_20260801` toolset.

**Advisor tool (beta):** the advisor must be at least as capable as the executor, the model doing the work. A Claude Fable 5.2 executor accepts only `claude-fable-5-2` or `claude-mythos-5-2` as its advisor. Any other choice, including Claude Fable 5.1, returns a 400 `invalid_request_error`. Changing the advisor's `model` edits `tools`, so make that change in new conversations.